"Claude with Amazon Bedrock", a Claude Academy course on using Claude models through the AWS Bedrock API, has three prerequisites. Learners need proficiency in Python programming. They need basic knowledge of handling JSON data. They also need an AWS account with Bedrock access, so the account must have that access before they start.